**How can I check whether a claim I captured from a Google AI Overview is really backed by the pages it links to?**

The `aio-attribution-verification` skill is built for that audit. It is part of the AEO & AI Overview Optimizer plugin by Automations.app in the Claude plugin marketplace. As the listing describes it, the skill audits whether a captured AI Overview or AI Mode statement is actually supported by its linked evidence. While doing so, it preserves the distinctions between four cases: citation, mention, omission and inaccurate attribution. A mention is therefore kept separate from a citation, and an omission is kept separate from an attribution that is inaccurate. The audit applies to a statement that has been captured.